**Q: A Claude API beta endpoint rejected our External Key over its provider. How do we find out which key management service the endpoint expects?**

The error message tells you. The code is `external_key_provider_mismatch`, returned with HTTP status 400, and it means the External Key is held by a key management service that this endpoint does not take. According to the Claude API beta reference, the message names two things: the field concerned and the service that the endpoint takes.

The details object, `BetaExternalKeyProviderMismatchErrorDetails`, repeats the code and has no field for the service:

```json
{ "error_code": "external_key_provider_mismatch" }
```